Halfway through fixing a bug, a mobile app engineer needs to look up an old design note, correct an outdated paragraph in a team document, and change an entry in the table where his team tracks work. All three are in Notion, and each trip to the browser pulls him away from his code.

The Notion plugin for Claude Code lets him do these things without leaving his development environment. It supports five kinds of work: searching across the entire Notion workspace, retrieving pages and databases, creating new documents, updating existing content, and managing database rows. For him, the design note is a search followed by retrieving a page, the outdated paragraph is an update to existing content, and the tracking entry is a database row. The plugin both reads from Notion and writes to it.